`env -u ANTHROPIC_BASE_URL`, placed at the start of each `ant` command on a privileged profile, keeps that profile's token from reaching a proxy or gateway named in the `ANTHROPIC_BASE_URL` variable. `ant` is Anthropic's CLI for the Claude API, and a privileged profile holds a scope such as `org:admin`. An existing profile keeps the base URL of its first login, so also reset it after logging in:

```sh
env -u ANTHROPIC_BASE_URL ant profile set base_url https://api.anthropic.com --profile admin
```